**Q: What does an MCP Lead Maintainer actually do that a Core Maintainer doesn't?**

A Lead Maintainer in the Model Context Protocol project does everything a Core Maintainer does and takes on three further duties. Under SEP-2148 (the MCP Contributor Ladder, created 2026-01-15), those duties are appointing and removing Core Maintainers, holding final authority on contested governance decisions, and setting project-wide strategic direction.

Core Maintainers hold final decision-making authority for MCP's technical direction, and their responsibilities include stewardship of the project vision and design principles, governance and policy decisions, and external representation of MCP. A Lead Maintainer carries all of those responsibilities as well.